**Searching for a history edit that isn't there**

A developer gets ``Invalid `signature` in `thinking` block`` from the Claude API and compares the system prompt, tools and earlier messages with the previous request, finding no difference. The error text itself explains why. An edited conversation adds the words "bound to a different conversation," and this message doesn't have them. Resending with the beta setting `thinking.block_binding.prefix_mismatch_behavior` at `"drop_block"`, or at anything else, still yields a 400, since this failure ignores the setting. What the shorter message reports is a tampered signature on the thinking block.